`screenshot` is the driver method that captures a tab for Claude's browser use tool in the beta toolset of the Python and TypeScript SDKs. Its input, `BetaBrowserScreenshotInput`, carries a `tab_id`. Its output, `BetaScreenshotResult`, holds base64 image data and a media type. Python spells that field `media_type`, and TypeScript returns `{ data, mediaType: "image/png" }`. The `backend` attribute below is your own browser automation wrapper.

```python
def screenshot(
    self, context: BetaToolsetCallContext, input: BetaBrowserScreenshotInput
) -> BetaScreenshotResult:
    data = self.backend.png_base64(input.tab_id)
    return BetaScreenshotResult(data=data, media_type="image/png")
```